Each month, an operations lead at an engineering consultancy on Claude Enterprise assembles a report by hand on who used Claude and what it cost. She also looks after roles and plugins, and she would like to script all of it.

The Anthropic CLI (`ant`) reaches these areas through the Admin API. Version 1.27.0 (2026-08-26) added support for Organization API endpoints, and version 1.37.0 (2026-09-30) recorded them as generally available. Version 1.37.0 also added these to the Admin API:

- Claude Enterprise analytics
- spend limits
- RBAC (role-based access control) groups and roles
- per-user usage and cost reports
- Plugins and Plugin Marketplaces

That release allowed removing a plugin's org-wide installation setting too. On 1.37.0 or later, the per-user usage and cost reports cover her monthly task.